**Worked example: a workspace header, a system prompt and a user profile in one Claude API request**

A team's TypeScript service calls the Claude API with a key that is not scoped to one workspace. It also wants each request to carry a coding-assistant system prompt and a user profile.

The workspace comes first, at client construction. Because the key does not determine a single workspace, the team supplies the `anthropic-workspace-id` header through `defaultHeaders`.

User profiles live under `client.userProfiles`, in the SDK's non-beta namespace. The service makes one with `client.userProfiles.create(...)`, fetches one by id with `client.userProfiles.retrieve(id)`, and lists them with `client.userProfiles.list()`. The id of the returned profile is what connects it to a request: it goes in the `user_profile_id` parameter of `client.messages.create`. Below, `profileId` holds that id.

```typescript
import Anthropic from "@anthropic-ai/sdk";

const client = new Anthropic({ defaultHeaders: { "anthropic-workspace-id": "wrkspc_..." } });

const response = await client.messages.create({
  model: "claude-opus-5-6",
  max_tokens: 16000,
  user_profile_id: profileId,
  system:
    "You are a helpful coding assistant. Always provide examples in Python.",
  messages: [{ role: "user", content: "How do I read a JSON file?" }],
});
```

Underneath is the basic message request: `model` set to `claude-opus-5-6`, `max_tokens` set to 16000, and a `messages` array with one user turn. The system prompt sits beside those fields as the top-level `system` parameter. The team wrote it as a string. Their other option was an array of text blocks, for example `[{ type: "text", text: STABLE_SYSTEM, cache_control: { type: "ephemeral" } }]`, where `STABLE_SYSTEM` is a constant holding the prompt.